Priya is starting an agent that plans warehouse restocking: it reads inventory levels, calls supplier tools and drafts purchase orders. She has no test results yet and doesn't want to spend a week trying every Claude model and setting before the first prototype runs.

Claude Platform has a recommended starting point that covers most agent workloads: the newest Claude Opus model, left at its default effort. Effort is the per-request setting that trades cost against intelligence. Among the models in Anthropic's cost measurements, the newest Opus is Claude Opus 5.5, whose default effort is `medium`.

That choice is a baseline to test. Priya should run it on her own restocking tasks and record how many it completes and what each completed task costs, counting failed attempts in the spend. Other models and effort levels can then be judged against those numbers.